**"a POST with a form body is refused" (Claude Tag)**

An HTTP 403 reason beginning "request blocked: this credential has restrict_credential_minting set, so a POST with a form body is refused" means that the Google Cloud identity was connected to Claude Tag with **Block requests that mint new credentials** selected, and Claude sent a `POST` labeled as a form. `curl -d` applies that label unless the command sets another `Content-Type`. Ask Claude to send the body with its real content type, or as JSON with this header:

```
Content-Type: application/json
```